Sana looks after her team's build pipelines and plans to have Claude Code cloud sessions edit their GitHub Actions files. While she's connecting GitHub with `/web-setup` in the Claude Code CLI, a warning says her GitHub CLI token doesn't have the `workflow` scope.

The warning doesn't block her, and she could continue. The risk comes later: GitHub can reject some pushes made with that token, and pushes that change GitHub Actions workflow files are one example. Because that's exactly the work she has in mind, she adds the scope first. In her shell she runs:

```bash
gh auth refresh -s workflow
```

Then she goes back to Claude Code and runs `/web-setup` again.